How does a new agent session on the Claude API learn that an earlier session left notes behind? It looks: viewing the `/memories` directory is its default opening action, and any files saved earlier show up there for it to read and build on. If the directory is empty, the agent has no prior knowledge to draw on. The developer does not need to script this first step, because it follows from the check-memory-first system prompt that the `memory_20250818` memory tool injects automatically.